Writing up why product metrics moved each week draws on the same metric definitions and the same instructions every time. A Claude Cowork user who wants those, along with memory, to stay attached can take the folder that holds the data exports and narratives and create a project from it.